One MCP endpoint, one HTTP POST per message, and replies delivered either as a JSON object or as a Server-Sent Events (SSE) stream tied to the request: that pattern describes the Streamable HTTP transport of the Model Context Protocol in revision 2026-07-28. A client using it should expect either reply form, and any SSE stream it receives is request-scoped.